Organizations employing hundreds to thousands of engineers are the typical customers for Droids, a set of autonomous AI systems that take on labor-intensive software development work. These enterprise customers get the Droids from Factory, a company founded in 2023 that uses Claude to power them, as Anthropic reported in its case study on Factory.